**Can I still use Claude Opus 4.1?**

*I'm reviving a side project that has `claude-opus-4-1-20250805` hardcoded for the Claude API. I remember a deprecation notice, but deprecated models keep running, don't they?*

They run only until their retirement date, and this one has passed. Anthropic announced the deprecation of Claude Opus 4.1 on June 5, 2026, then retired it on the Claude API on August 5, 2026. A retired model is no longer available, so requests naming `claude-opus-4-1-20250805` fail.

Swap the hardcoded ID for `claude-opus-4-8`, the replacement Anthropic recommends for Claude Opus 4.1. Claude Opus 4.8 is an active model. Since your project was written against the older one, rerun your tests after the change.